**Minimal valid definition for Claude's code execution tool?**

Two fields, and no additional parameters are required:

```json
{
  "type": "code_execution_20250825",
  "name": "code_execution"
}
```

Both fields are fixed. The `name` has to be `code_execution`, and `type` chooses the tool version. Three versions are current on the Claude API: `code_execution_20250825`, `code_execution_20260120`, and `code_execution_20260521`. Every supported model accepts all three, though on Claude Haiku 4.5 the newer two behave like `code_execution_20250825`, because programmatic tool calling and REPL state persistence aren't available there. Put the object in the request's `tools` list.